**Q: I like commenting my code generously and adding usage notes to the README. How much of that fits in anthropic-sdk-rust?**

Very little. The repository's CLAUDE.md says to write no comment by default and to prefer a clearer name. When a comment is needed, it runs a line or two and states a non-obvious why. It never restates the code, narrates its history, records tracked work or notes what another SDK does.

Public API is the exception: it gets a doc comment, which you update when the behavior changes. As for `README.md`, don't add documentation there. Documentation goes on the docs site, and the link to that site is the README's only documentation link.